**Q: My single frontier agent came in cheaper than my orchestrator-and-workers team in Claude Managed Agents. Did I just disprove the pattern?**

Check how much each side verified first. The authors of the Claude Cookbook orchestrator-pattern notebook observed that a solo frontier agent left to its own judgment reads far less, one source per fact, and does come in cheaper than the team. That cheaper run is a different, lower-rigor product, so the bills aren't comparable. Compare the two only with the verification standard held fixed. The notebook's solo control spells its standard out in the system prompt: verify every fact from at least two independent fetches, re-fetch when two sources disagree, and never carry a fact forward on one source or from memory.